**Q: Two things. I'd like Claude in the VS Code sidebar instead of a tab, and my teammate wants it in the terminal. Which settings?**

The Claude Code VS Code extension has one setting for each.

For you, `claudeCode.preferredLocation` decides where Claude opens. It takes `sidebar` or `panel`, and the default is `panel`. Despite the name, `panel` means an editor tab, so choose `sidebar`. Running **Claude Code: Open in Side Bar** from the Command Palette also makes the sidebar the default place.

For your teammate, `claudeCode.useTerminal` launches Claude in terminal mode instead of the chat panel. Its default is `false`, so they need to turn it on.